# Before the call: the five prep steps of Common Room's call-prep skill

The call-prep skill in the Common Room plugin for Claude builds a call briefing in this sequence.

**Step 1: Account and attendees.** A company name is required, while attendee names are optional. With a `~~calendar` connector available, Claude searches upcoming meetings with that company for attendees, meeting time and agenda. With no attendees and no calendar match, it asks who from the company will be on the call.

**Step 2: Account research.** Claude follows the plugin's account-research skill, giving priority to recent product signals, open opportunities or the renewal timeline, risk signals (declining usage, support tickets, churned seats) and key recent events (funding, executive change, new hire). Gong and call recording activities come first in the activity history because they show what was said in earlier conversations, and recordings are not filtered out by activity origin.

**Step 3: Contact research.** Each external attendee goes through the contact-research skill: role and influence in the buying process, their own activity, recent signals of current priorities, and their Spark persona if available.

**Step 4: Synthesis.** The research becomes a call objective (discovery, demo, expansion, renewal or QBR), 3–5 talking points, 2–3 likely objections or topics, and a recommended outcome. Every talking point rests on a specific signal and is tied to the user's product using company context (what the user's company sells and to whom).

**Step 5: Recency check.** Web search comes after the Common Room research and only adds newer items. Claude searches `"[company name]" news` over the last 14 days and `"[full name]" "[company name]"` for each attendee. A significant finding, such as a new round or a major hire, goes in the briefing's Signal Highlights section; the rest gets a brief mention.